Kenji coordinates volunteers for a food bank and needs a schedule built this week. His Claude message box shows two options, **Chat** and **Cowork**, and he wonders whether he should postpone the job until his account gets the single-conversation version he heard about.

He doesn't need to wait. Seeing both options means that the unified Claude experience, where chat and Claude Cowork share one conversation, hasn't been enabled for his account yet. Until it is, Kenji keeps using chat and Cowork separately. Anthropic labels this separate setup Cowork (Legacy): the guide "Get started with Cowork (Legacy)" explains how to start a Cowork session, and "Manage Cowork on Team and Enterprise plans (Legacy)" is for people who manage an organization.

The unified experience is available on Pro, Max, and Ultra plans, and on Team and Enterprise plans where **Chat and Cowork unified** is turned on.